**Two identifiers, only one belongs in the Azure grant for Claude**

Anthropic's application has a published client ID, and its service principal in your Entra tenant has an `id`. When you grant access to a customer-managed encryption key (CMEK) for Claude through the Azure CLI, the `id` is the one to supply. If the service principal already exists, look it up first:

```bash
az ad sp show --id 8635ae1a-3e5d-44e8-a4ed-e0f614466f87 --query id -o tsv

VAULT_ID=$(az keyvault show --name <your-vault-name> --query id -o tsv)

az role assignment create \
  --role "Key Vault Crypto Service Encryption User" \
  --assignee-object-id <sp-object-id> \
  --assignee-principal-type ServicePrincipal \
  --scope "${VAULT_ID}/keys/<your-key-name>"
```

The looked-up value replaces `<sp-object-id>`.